The context window of Claude Sonnet 5 holds 1M tokens, while its max output, the ceiling on what one response can contain, is 128K tokens. That output figure is the limit for the synchronous Messages API. As for formats, Claude Sonnet 5 reads two kinds of input, text and images, and writes one kind of output, text. An application can show it a photographed chart, and the reply comes back in words.